One Python helper can send both first attempts, which have no credit token, and retries of refused requests, which may have one. For Claude's beta fallback credit feature, the helper calls the beta Messages endpoint, lists the beta header in `betas`, and leaves the token parameter out when nothing was passed. The Python SDK value that omits a parameter is `anthropic.omit`, the parameter is `fallback_credit_token`, and the header is `fallback-credit-2026-07-01`.

```python
client = anthropic.Anthropic()

def send(model, messages, token=None):
    return client.beta.messages.create(
        model=model,
        max_tokens=1024,
        cache_control={"type": "ephemeral"},
        messages=messages,
        fallback_credit_token=token or anthropic.omit,
        betas=["fallback-credit-2026-07-01"],
    )
```